**Handling several tool calls at once, and stale approval prompts**

*My Claude Managed Agents client answers calls one by one, and prompts stay open after someone else approves. How is this done properly in Python?*

Anthropic's reference loop (beta sessions API, Python 3.11+, `anthropic` 2.19.0+) answers calls concurrently in an `asyncio.TaskGroup`, keying tasks by (step, call ID). A step is the coroutine that prompts for approval or the one that runs the tool. After each streamed event, tasks whose step no longer applies are cancelled, such as a prompt for a call now allowed or closed, and newly needed steps start.

```python
def update_tasks(group) -> None:
    steps = {(next_step(call), call.id): call for call in calls.values()}
    for key in tasks.keys() - steps.keys():
        tasks.pop(key).cancel()
    for (step, call_id), call in steps.items():
        if step and (step, call_id) not in tasks:
            tasks[step, call_id] = group.create_task(step(call))
```

`next_step` returns a call's step or `None`; `calls` holds tracked tool-use events.